**Still learning async Rust. In a middleware closure for the Claude client, what are `request` and `next`, and what am I supposed to return?**

Middleware in the Anthropic Rust SDK (in beta) is code that runs around each request. The closure that you give to `middleware::from_fn()` receives two arguments: `request` is the outgoing request, and `next` is what you use to pass it on. A logging version looks like this:

```rust
let log = middleware::from_fn(async |request, next| {
    let response = next.run(request).await?;
    println!("{}", response.status());
    Ok(response)
});
let client = ClientBuilder::from_env().middleware(log).build()?;
```

Calling `next.run(request)` sends the request onward, and awaiting it yields the response. The closure then prints the status and hands the response back with `Ok(response)`. The final line attaches the middleware to the client.